Windsor.ai for Search Ads, a Claude marketplace plugin from Windsor.ai, comes with tools built for search ads. These are per-platform reports, a search terms report and a wasted spend report. According to its listing, users can find search terms and ad groups that spend without converting, check Quality Score, impression share and budget pacing, and compare campaigns.